Prioritization is a system prompt addition suggested in the Chief of Staff breakout of Anthropic's agent-sdk-workshop, an exercise whose agent prepares material for a startup CEO from mock documents. It tells the agent what to put first when several documents apply. The example line to add in `config.py` is: "When multiple docs are relevant, lead with the one the exec hasn't seen yet." Run the agent after adding it and read the output.